A backend developer at a travel agency wrote the service that hands each employee their Claude Desktop settings, and it checks who each token was issued for. Now he has to make the desktop app request a token that his service accepts.

His service is a bootstrap server, an HTTPS endpoint that returns per-user configuration. Claude Desktop sends it the user's browser sign-in token as Bearer, using the provider described in `bootstrapOidc`. In that object, `scopes` is a space-separated string, and the resulting token's audience must match what the bootstrap server validates.

```json
{"clientId":"YOUR_CLIENT_ID","issuer":"https://idp.example.com","scopes":"SCOPE_ONE SCOPE_TWO"}
```

He picks scopes that produce the audience his server expects. The field is required: an empty value is the likely cause when the provider shows `AADSTS900144` (Entra) or `invalid_request: scope`. In an MDM profile, the object is one JSON string.